**The `read` tool and offloaded output**

`read`, the built-in Claude Managed Agents tool for opening files on the local filesystem, is how an agent gets the complete text of an offloaded tool result. When a tool returns more than 100,000 characters, the output is saved to a file in the sandbox and the agent is handed two things: a truncated preview and the file's path. Passing that path to `read` gives access to the full content.